# Worked example: a CI job that fixes lint errors with the Claude Agent SDK

A team runs `claude -p` from the Claude Code CLI in continuous integration to clean up lint errors. They want to rebuild the job on the TypeScript Agent SDK and add two rules of their own about coding standards. Three decisions shape the system prompt, the instruction set that governs Claude's behavior for the conversation.

**Can the option be left out?** It can't if the team wants the same behavior as before. `claude -p` runs on the Claude Code system prompt by default, whereas the SDK's default is a minimal prompt. A migration from the CLI that aims for matching behavior has to set the `claude_code` preset.

**Does an unattended job need a custom prompt?** Nobody watches this job in a terminal, which might suggest writing a prompt from scratch. Unattended coding automation, whether it fixes lint errors or reviews diffs, nevertheless fits the preset, since the work itself is what the preset is written for. The team keeps the preset and gets the CLI's tool usage instructions and its security and safety instructions:

```typescript
import { query } from "@anthropic-ai/claude-agent-sdk";

const messages = [];

for await (const message of query({
  prompt: "Fix the lint errors in this repository",
  options: {
    systemPrompt: { type: "preset", preset: "claude_code" }
  }
})) {
  messages.push(message);
}
```

In Python the equivalent setting is `system_prompt={"type": "preset", "preset": "claude_code"}`.

**Where do the team's two rules go?** The preset can be combined with `append`, which places the developer's instructions after the preset text. Nothing is removed, making this the lowest-risk customization, and it is intended for product-specific rules such as coding standards, output format or domain context. The team therefore uses the preset with `append` for its coding standards.